Simple Chat App, the Claude Agent SDK demo in the GitHub repository anthropics/claude-agent-sdk-demos, relies on a different development tool for each half of the project. It uses Vite for frontend development with hot reload, and the Vite dev server runs on http://localhost:5173. It uses tsx to execute TypeScript on the backend, where files such as `server.ts` and `ai-client.ts` are written in TypeScript.